**Manual update versus registered agent report upload**

The entity-compliance skill in the corporate-legal plugin (anthropics/claude-for-legal) tracks entity filings in `compliance-tracker.yaml`. Two of its update sub-modes differ in where the new information comes from.

| | Manual update | Report upload |
|---|---|---|
| Command | `/corporate-legal:entity-compliance --update` | `/corporate-legal:entity-compliance --update --from-report` |
| Input | The attorney's statement of what was filed, when, and for what fee | A compliance report from CT Corp, National Registered Agents or a similar service |
| Format | A message to Claude | PDF, CSV or Excel |

In a manual update, the skill has Claude change four values: `last_filed` takes the filing date, `last_fee` takes the fee, `status` becomes `current`, and `last_updated` in the tracker's metadata is refreshed.

An upload involves more reading. For every entity in the document, Claude is to extract the filing type and due date, the last filed date where one is present, the good standing status with the date it was confirmed, and any flags or warnings the agent has raised.

Uploads also need a matching step. Entities in the report are paired with tracker entities by name, and near-matches are flagged for confirmation. The skill's illustration is "Acme Holdings LLC" against "Acme Holdings, LLC", which are probably the same entity. The closing output looks like this:

```
Updated [N] entities from report.

Matched: [N]
Unmatched (in report, not in tracker): [list — may need to add to entity table]
Not in report (in tracker, no update): [list — status unchanged]
```